**How updates get noticed**

Marcus ships fixes to his Claude plugin for podcast show notes several times a week. He wonders whether he'll have to tell someone each time he pushes a change.

On the **Review and submit** step of a plugin submission to Anthropic's directory, in the developer portal at claude.ai/directory/manage, the setting **How new versions reach the directory** offers two choices: **GitHub push webhook**, which is selected by default, and **Scheduled check only**. With either option, the directory also checks the tracked branch or tag, meaning the one it follows for new versions, for new commits on a schedule. Marcus keeps the webhook, which he can set up after submitting if he has admin access to the repository on GitHub. Anthropic still checks each version before it can go live.